# Worked example: auditing the credentials in a Claude Tag Bundle

An administrator wants to know which outside services Claude can reach from Slack through one Claude Tag Bundle. Auditing what a Bundle holds is one of the reasons to use the Claude Tag API's credential endpoints, along with connecting services that take an API key, password, or private key, rotating secrets from a pipeline or secrets manager, and ending Claude's use of a credential. The API is in beta and limited to Claude Enterprise organizations.

The audit begins with a list call in the Python SDK:

```python
import anthropic

client = anthropic.Anthropic()

credentials = client.beta.organization.claude_tag.bundles.credentials.list(
    "capp_011CZkZjLP1cWxj5EtMmdgbq"
)

for credential in credentials:
    print(credential.id, credential.display_name)
```

The response is paginated, and the loop fetches further pages automatically as it needs them. The most recently added credential comes first.

Suppose the output contains an entry that the administrator's own pipeline never created. That is possible, because the list also covers credentials that people added outside the API, for example in claude.ai. To look at a single entry, pass its credential ID as the positional argument and the Bundle ID as the `bundle_id` keyword:

```python
credential = client.beta.organization.claude_tag.bundles.credentials.retrieve(
    "apc_01SvpyRQK3nN6eH9uhRA7n1q",
    bundle_id="capp_011CZkZjLP1cWxj5EtMmdgbq",
)

print(credential.display_name)
```

One field that the administrator should note is `read_only`. When it is `true`, the API can neither update nor delete the credential. A credential of a type that the API can't add is one such case. The Java and PHP SDKs name the field `readOnly`, and the C# and Go SDKs name it `ReadOnly`.